Two values control whether the sessions of a cron-scheduled agent in Claude Managed Agents (beta) use async tools, and `null` is not one of them, since it returns a 400 error. Send `{"type": "disabled"}` for off or `{"type": "enabled"}` for on, keeping in mind that on can raise the runtime and token costs of every run. Either object goes into the scheduled deployment's `async_tools` field (`AsyncTools` in C# and Go, `asyncTools` in Java and PHP) at creation or in an update.